**Q: A teammate and I both count Claude tokens on Google Cloud, but our URLs look nothing alike. Is one of us doing it wrong?**

You may both be right, because Google Cloud has two endpoints for Claude's Token Count API (beta Messages API).

The Google managed endpoint is on `aiplatform.googleapis.com`:

```
https://aiplatform.googleapis.com/v1/projects/$ANTHROPIC_VERTEX_PROJECT_ID/locations/global/publishers/anthropic/models/count-tokens:rawPredict
```

The Anthropic managed endpoint is on `claude.googleapis.com` and includes a workspace ID:

```
https://claude.googleapis.com/v1/projects/$ANTHROPIC_GOOGLE_CLOUD_PROJECT/locations/global/workspaces/$ANTHROPIC_GOOGLE_CLOUD_WORKSPACE_ID/invoke/v1/messages/count_tokens
```

Check the host name to see which one each of you calls. Both examples authenticate with a gcloud bearer token and use the `global` location. They differ in how the version is sent: the Google managed request has `"anthropic_version": "2026-10-21"` in the body, and the Anthropic managed request has the header `anthropic-version: 2026-10-21`.